**Q: I'm new to agents. Mine looks up a team, then everyone's expenses, then budget exceptions, and it feels slow. What's going on, and is there a better pattern?**

Those steps depend on each other, so traditional tool calling in the Claude API handles them as sequential round trips through the model. Claude fetches the team members, then the expenses for each person, then the custom budgets for anyone over the standard limit. Each round trip adds latency, and all the returned data flows through the model's context along the way.

Programmatic Tool Calling (PTC) aims to improve on this. Claude writes code that calls the tools and processes the large datasets in the code execution environment, rather than going back through the model for each tool invocation. The Claude Cookbook tutorial of November 24, 2025 walks through this same expense scenario in Python.